**Sonnet, Opus, Mythos or Fable: which versions qualify?**

An app on Sonnet can have the Claude Messages API retry its refusals if it calls `claude-sonnet-5-5` or `claude-sonnet-5-6`. For Opus, the qualifying IDs are `claude-opus-5`, `claude-opus-5-5` and `claude-opus-5-6`. Mythos has two, `claude-mythos-5-1` and `claude-mythos-5-2`, while Fable has three: `claude-fable-5`, `claude-fable-5-1` and `claude-fable-5-2`. With a model outside this set, client-side fallback is the alternative. Together these IDs make up the supported models for server-side fallback, which is in beta.